An IT administrator at a logistics firm has been asked to script an inventory of everything attached to one of her organization's Claude Tag configurations, and she does not know how many places she has to look. For a Claude Tag bundle, the Anthropic Python SDK gives her five. A bundle is a beta organization resource identified by a `bundle_id`, and its sub-resources hang off `client.beta.organization.claude_tag.bundles`: `plugins`, `repositories`, `credentials`, `domains` and `targets`. All five have endpoints beneath `/v1/organizations/claude_tag/bundles/{bundle_id}/`, so one bundle ID is enough to reach each of them. With `client` as the SDK client, her inventory makes five calls:

```python
bundles = client.beta.organization.claude_tag.bundles
plugins = bundles.plugins.retrieve(bundle_id)
repositories = bundles.repositories.retrieve(bundle_id)
credentials = bundles.credentials.list(bundle_id)
domains = bundles.domains.list(bundle_id)
targets = bundles.targets.list(bundle_id)
```